# Memo to finance: why one Claude request is charged at two prices

Our coding agent uses the advisor tool, a beta feature of the Claude Messages API (header `advisor-tool-2026-03-01`). A lower-cost model, the executor, does the task and sometimes consults a stronger model, the advisor. Each consultation is a separate sub-inference charged at the advisor model's rates.

Here are the `usage.iterations` entries from a response with one consultation, in order:

| Order | `type` | Input tokens | Output tokens | Rate applied |
| --- | --- | --- | --- | --- |
| 1 | `message` | 412 | 89 | Executor |
| 2 | `advisor_message` (`"model": "claude-opus-5-6"`) | 823 | 1612 | Advisor |
| 3 | `message` | 1348 | 442 | Executor |

The headline `usage` figures for this response are 1760 input tokens and 531 output tokens. They come from rows 1 and 3 alone: 412 + 1348 and 89 + 442. Row 2 is left out of the headline because it is priced differently, so a report built from headline figures omits all advisor spend.

**Is the more expensive row worth paying for?** Advice is short. It typically runs 400 to 700 tokens of text, or 1,400 to 1,800 tokens when the advisor's thinking is included. The saving exists because the advisor never writes the full final output. The executor produces it at the lower rate.

**Does a Priority Tier commitment on the executor model cover row 2?** It does not. Priority Tier is applied model by model. Consultations run at Priority Tier only when the organization also holds a commitment on the advisor model.